A beekeeper who maintains a hive-records website wants Claude Opus 5.6 to reason carefully over feeding arithmetic. She is testing from a terminal and wonders whether some special opt-in header is needed.

It is not. Adaptive thinking on `claude-opus-5-6` uses the three ordinary headers, `Content-Type`, `x-api-key` and `anthropic-version`, and no `anthropic-beta` header. The `thinking` object names the mode and sets `display` to `summarized`, while `output_config.effort` raises the depth from this model's `medium` default to `high`.

```bash
curl https://api.anthropic.com/v1/messages \
  -H "Content-Type: application/json" \
  -H "x-api-key: $ANTHROPIC_API_KEY" \
  -H "anthropic-version: 2026-10-21" \
  -d '{
    "model": "claude-opus-5-6",
    "max_tokens": 16000,
    "thinking": {"type": "adaptive", "display": "summarized"},
    "output_config": {"effort": "high"},
    "messages": [{"role": "user", "content": "How much syrup for 14 hives at 1.5 liters each per week for 6 weeks?"}]
  }'
```